An e-commerce analytics company uses one report generator for all of its merchants. Some merchants passed the eligibility check for zero data retention (ZDR) and some didn't. After the developer pointed the generator at a new Claude workspace, part of the job could no longer reach things it had created in the old one.

Two rules of workspace separation are in play on the Claude API, Claude Platform on AWS, and Claude Models on Google Cloud (Anthropic managed).

First, a workload serving more than one group decides the workspace request by request, using the company's eligibility results. For models the ZDR terms cover, eligible merchants go through the ZDR workspace and the others through the one with 30-day retention.

Second, some resources are scoped to a workspace, and a workload loses access to those once it moves. The developer should check which resources are workspace-scoped before changing the routing.